**Q: Our Java app only adds plain-string turns and feeds Claude's replies back into the next request. Do we have to rewrite that for SDK v3, and will our recorded JSON fixtures drift?**

Those calls survive the move from v2 to v3 (API version `2026-10-21`), even though `MessageParam` became a union of per-role classes. These don't change:

- `addUserMessage`, `addAssistantMessage`, and `addSystemMessage` called with a `String`
- `addMessage` called with a `Message` or a `MessageParam`
- `Message.toParam()`

The message JSON that the SDK sends is also the same, with one exception: a beta system message now has `role` before `content`. A fixture that compares raw strings for such a message needs updating. Code that does need edits includes `MessageParam.builder()` calls and the builder methods that take lists of content blocks.